A team lead has two jobs on her desk: a well-defined fix to an existing service and a loosely sketched new feature. She wonders whether one kind of AI help suits both. Delivery Hero splits such work between two tools, according to a Claude customer case study. Herogen, its own software delivery agent, is designed for autonomous task completion on existing code. Claude Code fills a different role, supporting engineers in more exploratory work: building new projects from scratch, experimenting with design approaches, and developing features that benefit from back-and-forth between the developer and the model. Rodrigue Schäfer, Delivery Hero's Vice President of Platform, described the relationship as a "symbiosis between the engineer and the agent." By Delivery Hero's division, the defined fix is Herogen's kind of task and the sketched feature is Claude Code's.